Book-club members discuss whole novels with Claude, and the app caches each long conversation. Its founder wonders whether moving a declined question to another model means paying to write that conversation to the cache all over again.

Fallback credit addresses this cost. When a refused request is retried and the credit is redeemed, the cached conversation isn't billed as a second cache write.

Who redeems it depends on how the app calls Claude. The book-club server uses a Claude SDK, so it can install client-side fallback, beta middleware that retries refusals on a list of models and redeems the credit automatically. An app that calls the Claude API directly over HTTP, or one that needs custom retry logic, writes the retry itself and uses fallback credit there. With the middleware, each retry is still a separate request at the fallback model's prices.